**Manual or automatic: two routes to a plugin's subagent**

A user who wants a particular subagent from a plugin, such as the one defined in `code-reviewer.md`, can call it by hand. A manual call is not the only route, because Claude Code can also pick one automatically based on task context. This usage applies to the plugin component called agents, the `.md` files kept in `agents/`, as described by the `plugin-structure` skill in the anthropics/claude-plugins-official repository.